A code search for `slack_channel_id` across an airline caterer's repositories returns almost nothing, although the developer knows that services in C#, Go, Java and PHP all handle that value when they manage Claude in Slack.

The search misses because those SDKs rename the fields of the Claude Tag API, a beta for Claude Enterprise organizations only:

| API field | Java | PHP | C# and Go |
| --- | --- | --- | --- |
| `slack_channel_id` | `slackChannelId` | `slackChannelID` | `SlackChannelID` |
| `slack_workspace_id` | `slackWorkspaceId` | `slackWorkspaceID` | `SlackWorkspaceID` |

Java ends in `Id`, PHP ends in `ID`, and C# and Go also capitalize the first letter. A case-insensitive search for the names without underscores finds all of them.

Whatever the spelling, each hit needs checking for context. As a query parameter the field takes Slack's own ID, while in a request body or response it holds the API-issued `slch_` or `slws_` ID.